**Fetch, merge, publish: recovering a stalled artifact update**

Three steps get an artifact published when Claude has halted because its work is based on an older version: fetch the current version of the artifact, merge Claude's changes into it, and publish once more. Ask Claude for this in Claude Code only if it stopped on its own without publishing. The sign that this is the right remedy is a `Not published: Claude sent the same content again...` or `Not published: Claude sent its changes again...` line whose last sentence is `Claude needs to work from that newer version first.`